# Permanent, automatic or yours: sorting App Attest behavior for Claude

When a Swift app authenticates to Claude with `.appAttest` in Claude for Foundation Models (beta, for the OS 27 betas), each part of the system falls into one of three groups. App Attest is Apple's service for verifying an app, and an app integration is the app's registration in the Claude Console.

**Permanent: decide with care**

- *The workspace.* An integration bills one workspace and can't be reassigned. That workspace must not have Anthropic Human Review turned off. Creating the integration takes the organization's admin role and your Apple Developer Team ID.
- *Revocation.* An integration holds the Team ID and as many as 32 bundle IDs, and revoking it cuts off all of them irreversibly. On the App integrations page, which covers all workspaces and offers a **Workspace** filter, open the row's **More actions** menu, select **Revoke** and confirm. Existing tokens stop being valid and no new ones can be requested. Recovery means a new integration plus an updated app using its client ID.

**Automatic: the package handles it**

- *First use on a device.* The app asks Anthropic for a challenge, has Apple's `DCAppAttestService` attest the device, and exchanges the verified result for an access token. The package runs all of this.
- *Renewal.* Tokens expire after 1 hour, and the package requests the next one. You write neither flow.

**Yours: nothing else covers it**

- *Knowing the user.* Attestation establishes that the build is the genuine, unmodified app you registered. Tokens are scoped to the workspace, can only send messages and count tokens, and contain no end-user identity. Any per-user rule lives in your app.